**Q: Does the operating section of the initiating-coverage cash flow template begin at net income and adjust from there? That's what I'd expect.**

It does. Step 5 (Build Cash Flow Statement) of Task 2 in the initiating-coverage skill, from the equity-research plugin in Anthropic's financial-services repository, reaches Cash from Operations through these rows:

```
Net Income
Adjustments:
  Depreciation & Amort.
  Stock-based comp
  Other non-cash

Changes in WC:
  Accounts Receivable
  Inventory
  Accounts Payable
  Other working capital

Cash from Operations
```

Three non-cash adjustments follow net income: depreciation and amortization, stock-based compensation and other non-cash items. WC stands for working capital, and its changes are split into receivables, inventory, payables and other working capital.